**Time savings, skill sharing and harder tasks in a Claude pilot**

Significant time savings in content generation and in answering requests for proposals (RFPs), improved collaboration and skill sharing across teams, and a greater likelihood that team members would take on complex tasks: Anthropic lists these three outcomes alongside satisfaction and productivity gains in one of its Claude Enterprise case studies. All of them come from the initial pilot program that GitLab ran with Claude for Work.